A dashboard builder at a software reseller has two problems. Her dropdown fields display internal codes where readers expect friendly names, and she needs to break results out by quarter. The Salesforce REST API reference in Anthropic's claude-tag-plugins repository lists the functions of SOQL, Salesforce's query language, that address both. `toLabel()` returns a picklist's label instead of its API value, which fixes the display. The date functions include `CALENDAR_YEAR()`, `CALENDAR_MONTH()`, `CALENDAR_QUARTER()`, `DAY_IN_WEEK()`, `DAY_ONLY()`, `HOUR_IN_DAY()`, `FISCAL_YEAR()` and `FISCAL_QUARTER()`, so both a calendar and a fiscal quarter function are available to her. The list also has `FORMAT()`, `CONVERTTIMEZONE()` and `convertCurrency()`.

```
SELECT toLabel(Industry) FROM Account
```